An escape-room booking service shows staff an "experimental" badge on any assistant function that might change. Its developer begins a lookup table, model by model and API by API, to decide when the badge belongs on the function that reads room status from a private server.

No table is needed, because the answer is constant. That function depends on MCP tunnels on Claude Platform, which connect a workspace to private Model Context Protocol (MCP) servers, and the feature has exactly one availability status: research preview. It holds whether the model is `claude-sonnet-5-6`, `claude-opus-4-8` or any other, and whether the call comes through the Messages API or Claude Managed Agents.

The badge can therefore stay on permanently for now. Research preview here means "as-is," without uptime, support or continuity commitments, on a Cloudflare transport that carries no availability commitment. Anthropic may modify or discontinue MCP tunnels at any time.